**Ending a Zoom RTMS stream from the backend**

When a backend wants to end a Zoom RTMS stream cleanly, it sends `msg_type` 21 with the stream's identifier over the signaling WebSocket, the control-plane connection. The matching response type is 22. In the March 2026 notes that accompany its manual WebSocket example, the partner-built Zoom plugin in anthropics/knowledge-work-plugins gives these numbers the names `STREAM_CLOSE_REQ` and `STREAM_CLOSE_RESP`. The message body in the example holds two fields:

```javascript
{ msg_type: 21, rtms_stream_id: streamId }
```